Restoring the earlier state after a privileged Claude API login starts before the login: the `*` in the output of `ant profile list` shows which profile of the `ant` CLI to return to. If nothing was marked, or the mark was on the privileged profile, any other profile from the list will do. With no alternative at all, and only then, the fallback deletes every profile and credential:

```sh
env -u ANTHROPIC_BASE_URL ant auth logout --all
```

In all other cases, the switch is made with `ant profile activate <profile>`.